To get a key for retrieving Claude chats, files, and activity events programmatically, an Owner in a Claude Enterprise organization opens Organization settings > API, finds Keys, and clicks "+Create key". The result is a Compliance API key restricted to that Owner's organization. Creating keys is a different permission from turning the API on or off, which only the Primary Owner can do on the same page.